Halfway through a round of review fixes, Claude stopped pushing to Jonas's GitHub pull request and left a note that it was on hold. The note doesn't mention the repository's monthly spend limit.

A comment opening with the general wording `PR Steward is paused on this pull request` comes from PR Steward, the Claude Code feature that watches pull requests. It has two possible causes, and the comment says which applies: usage credits ran out while PR Steward was working, or billing setup is unfinished.

Jonas should ask an Owner of his Claude organization to add usage credits or raise the spend limit, or to finish billing setup as the comment describes. After that, PR Steward picks up again at the next push or comment on the pull request.